**Questions to send an identity vendor before accepting Claude Managed Agents grants**

A team that buys its OAuth authorization server, rather than building it, has to learn whether the product can handle workload authorization grants. These grants are a Claude API beta, available by request. Each grant is a short-lived JWT from Anthropic that names a Claude Managed Agents agent and the organization behind it, in a format based on the Workload Authorization Grant draft specification. Ask the vendor:

1. **Does the token endpoint take RFC 7523 JWT bearer requests from unauthenticated clients?** Anthropic posts a form-encoded body with `grant_type` set to `urn:ietf:params:oauth:grant-type:jwt-bearer` and the JWT in `assertion`. No client ID or secret comes with it.
2. **Can our logic read the JWT header as well as the claims?** Both are needed. One mandatory check is that the `typ` header equals `oauth-wag+jwt`.
3. **Can we edit the published authorization server metadata?** We must add `urn:ietf:params:oauth:grant-type:jwt-bearer` to `grant_types_supported`. Listing `urn:ietf:params:oauth:grant-profile:wag` under `authorization_grant_profiles_supported` advertises support, but it is optional, so a "no" on that field does not rule the product out.

Two points stay with your own team. First, the MCP server has requirements of its own: it implements MCP authorization (specification version 2025-11-25), uses the streamable HTTP transport, and answers at a public `https` URL on the default port. Second, if the vendor mentions existing support for Claude Tag, do not count it as an answer to these questions. Claude Tag tokens have a different format and fail the Managed Agents checks, so the two need separate handling.